Private vulnerability reporting is enabled across the Model Context Protocol (MCP) project's repositories: on the specification repository, on every official MCP SDK repository, and on every project repository. It lets a reporter open a private advisory on the affected repository instead of exposing the security issue in a public issue, discussion or pull request, which MCP policy prohibits.